**Verifying in Python that a new $5 ceiling took effect**

After changing the spend limit of a Claude Managed Agents (beta) session that already has a budget, the returned object shows the cap now in force. A $5 limit reads back as `500`, because amounts are strings counting US cents, and decimal forms such as `"25.00"` are rejected.

```python
updated_session = client.beta.sessions.update(session.id, budget={"type": "limit", "max_list_cost": {"amount": "500", "currency": "USD"}})
print(updated_session.budget.max_list_cost.amount)  # 500
```

The attribute to inspect in the Python SDK is `updated_session.budget.max_list_cost.amount`. Acceptance requires the new cap to exceed what the session has already consumed.